**I've found the right origin folder for the Claude Office add-in on macOS. Which part is the chat history?**

Inside the origin's folder, the Claude Office add-in's chat history is at `IndexedDB/<uppercase SHA-256 of "claude-chat-history">`. In other words, the name is a hash of the string `claude-chat-history`, written in uppercase. You can compute that hash yourself and match it against what you see:

```bash
printf 'claude-chat-history' | shasum -a 256
```

For Excel, the origin folders sit under `~/Library/Containers/com.microsoft.Excel/Data/Library/WebKit/WebsiteData/Default`. Each Office app has a separate sandbox container on macOS, so each keeps a separate history.